**Calling another API from an MCP server's tools**

Tools on an MCP server sometimes call a second system, such as a company's room booking system. For those calls, plan a separate secret, for instance an API key that the MCP server holds for that system. If the server uses OAuth sign-in, don't reuse the per-person secret that arrived with Claude's request. That secret, the OAuth access token, is for your MCP server alone, and forwarding it to any other API is prohibited by the MCP specification.